**Briefing: how Step 1 research feeds a protocol's Introduction**

*Subject.* The clinical-trial-protocol skill in Anthropic's healthcare plugin, anthropics/healthcare on GitHub, carries out clinical research in Step 1 and writes the protocol foundation in Step 2. Step 2 requires the file `waypoints/01_clinical_research_summary.json`, and the Introduction takes citations and NCT numbers (registry identifiers for trials) from that research.

*Study Rationale.* The paragraph titled "Why This Study Now" can use recent FDA guidance and similar trials from Step 1. It sets these beside other timely developments, such as a new intervention or new disease understanding, and beside preclinical data and pilot studies. The impact paragraph after it looks forward to the study's contribution, its bearing on clinical practice or regulatory decisions, and the research it enables.

*Background.* Section 2.2 has five lettered parts: a disease overview, the current standard of care, a device or drug background, the rationale for the intervention, and similar trials with lessons learned.

- The standard-of-care part describes first-line treatments and cites pivotal trial outcomes by NCT number, with response, survival and symptom-improvement statistics. Its limitations include the percentage of responders, safety and tolerability issues, cost and access barriers, and unmet needs in subgroups.
- In device protocols, the clinical experience part cites three to five published studies. Registry data, post-market surveillance, efficacy and safety outcomes, adverse event rates, complications and remaining evidence gaps complete it.
- The similar-trials part identifies three to five trials, giving NCT number, title, sponsor, design, N and key results. It records the lessons they teach and how the current study differs.

*Argument for the intervention.* Part D explains biological plausibility and supporting evidence, says what is novel (first in indication, a new dose or regimen, or a new population), and justifies the design: randomized controlled trial versus single-arm, comparator and duration.